Browser and mobile client code must never expose the SDK Secret used with the Zoom Meeting SDK, and the signature has to be generated only on the server. This rule leads the guidance on signatures in "Forum-Derived Top Questions (Meeting SDK)", a reference file of the partner-built Zoom plugin for Claude. That file labels signatures the "Most Common Root Cause" among the Meeting SDK issues it covers.